**Briefing: what `anthropic_beta_bedrock_agent` accepts and returns**

**Purpose.** `anthropic_beta_bedrock_agent` is a data source for retrieving a Managed Agents `agent` on Amazon Bedrock. It ships in the Anthropic Terraform provider, published as `anthropics/anthropic`.

**Status.** The provider is beta pre-release software. Anthropic warns that continued development may bring breaking changes that require configuration updates.

**Input.** A lookup needs one thing, the String `agent_id`, which uniquely identifies the agent. Among the optional arguments is `betas`, a List of String that adds values to the `anthropic-beta` header. The header already carries `managed-agents-2026-04-01` on every request, along with whatever `betas` the provider defines.

**Output.** All returned attributes are read-only, and they can be sorted by topic:

- Identity and labels: `id`, `name`, `description`, `metadata` and `resource_arn`.
- History: `created_at`, `created_by`, `updated_at` and `archived_at`.
- Configuration: `model`, `system`, `tools`, `skills`, `mcp_servers`, `multiagent` and `execution_identity`.

**Capabilities in detail.** The `tools` list comes back with every default filled in. The `skills` list contains folders of skills that the agent can use. Multiagent orchestration appears under `multiagent`, which is null for a single-threaded agent. The system prompt in `system` stays null until it is set, and so does `description`.

**MCP connections.** The MCP servers that the agent connects to are listed in `mcp_servers`. Every server is represented as an `aws_agentcore_gateway` object with two fields: `gateway_arn` for the gateway's ARN, and `name` for the unique server name that mcp_toolset configurations reference.